Claude Tag, which is Claude working in Slack channels on Team and Enterprise plans, isn't available to a Claude organization that has any of three configurations. They are Zero Data Retention (ZDR), customer-managed encryption (CMEK), and the HIPAA configuration for Claude Code (local mode) and Cowork (local mode). The ZDR conflict comes from storage: Claude Tag keeps channel memory and session transcripts, and ZDR doesn't permit that. A CMEK policy and the HIPAA configuration also don't allow the product.